`anthropic.ToolUnionParam` is the union type that wraps the Claude API's bash tool in the Go SDK. The tool goes in its `OfBashTool20250124` field as a pointer to an empty `anthropic.ToolBash20250124Param`:

```go
anthropic.ToolUnionParam{OfBashTool20250124: &anthropic.ToolBash20250124Param{}}
```

Python, TypeScript, Ruby and cURL need no wrapper and pass a plain object instead:

```json
{"type": "bash_20250124", "name": "bash"}
```

Both forms declare the same Anthropic-defined tool, which takes no `input_schema` and whose commands run in the developer's own code.